# Questions and answers: incomplete Claude Code searches on WSL, and getting more help

**My Claude Code searches on WSL (Windows Subsystem for Linux) return fewer matches than I expect. Can I improve that just by changing my prompt?**

Rewording is one of the fixes. Reduce the number of files searched by specifying a file type or a directory. For a file type, try "Find use of md5 hash in JS files". For a location, try "Search for JWT validation logic in the auth-service package".

**I have another issue, and no troubleshooting entry matches it. What can I check on my own?**

Two commands inside Claude Code help here. `/doctor` gives you a setup checkup, and `/mcp` shows the status of your MCP (Model Context Protocol) servers.

**How do I learn whether the issue is already known?**

The repository at https://github.com/anthropics/claude-code is the place to check for known issues. If your question is about what Claude can do, you can put it to Claude itself and ask about its capabilities and features.

**Which command sends a problem report to Anthropic?**

That command is `/feedback`, which you run within Claude Code.

**Do the same steps apply to a billing question?**

No. Problems with an account, billing or a subscription go to Anthropic support. For the procedure, read "How to get support" on support.claude.com, which also states who can reach a human agent on each plan.